**Comparing model destinations for a self-hosted Claude Managed Agents server**

With self-hosted Claude Managed Agents, you host the service and the sandboxes, while the model runs at Anthropic or at a provider that you choose. The place that receives the server's model calls is the inference provider. The secret that authenticates those calls is the inference credential, and its form follows from the destination.

| Where model calls go | Example of the inference credential |
| --- | --- |
| The Claude API (default) | A Claude API key |
| A cloud provider | That cloud provider's credential |
| Your own model gateway | The token that the gateway accepts |

Besides the Claude API, model calls can go to Amazon Bedrock, Claude Models on Google Cloud (Google managed), Microsoft Foundry, or a model gateway of your own.

One thing is common to every row. For each model call, the server sends the conversation up to that point, and tool activity is part of the conversation. The inputs that the agent gave its tools and the results that came back both travel to the provider. Picking a different row changes who receives that content.

The first row has an added detail. A model call to the Claude API also carries three identifiers:

1. The ID of the session.
2. The ID of the agent for that session.
3. The ID of the environment for that session.

When you compare destinations, write down two things for each candidate: the credential that the server will hold, and the party that will receive the conversation with its tool inputs and tool results.